Amara is writing the handler that runs when her bookkeeping agent asks to open a set of workflow instructions. Some sets are on disk and some are on remote servers, and she is tempted to prefetch the remote ones in the background.

The non-normative host sketch in SEP-2640, the Model Context Protocol (MCP) Skills Extension (created 2026-04-23, status Final), gives her a routing rule. Its skill-loading tool, `read_skill`, takes a `server` and the `uri` of a skill's `SKILL.md` instruction file. The host looks that pair up in its skill registry and branches on origin:

- A filesystem skill is read from disk.
- An MCP skill is fetched with `resources/read` from the originating server, at the moment of the call and not before.

One exception applies: when a verified copy is already in the host's cache, the fetch is not needed. Amara should skip the background prefetch.